A logistics company wants its dispatchers to ask Claude about shipments stored in an internal system. The developer has built an MCP server for that system and must now sketch, for the network team, everywhere a dispatcher's question will travel.

An MCP tunnel in Claude Enterprise fits this setup. It protects traffic between Anthropic and the tunnel stack that the company runs in its own network. The sketch needs three hops:

1. From the member's app to Anthropic, tool arguments and results pass through Anthropic's content delivery network (CDN), the same way any other Claude request or response does.
2. From Anthropic to the company's proxy, the request crosses the CDN and arrives through the tunnel client's connection.
3. From the proxy to the MCP server, the proxy decrypts the request and forwards it along a route. With an `http://` route, this last hop is unencrypted.